The 30-minute wait for scheduled runs on self-hosted Claude Managed Agents applies when every server is busy. A run from a scheduled deployment (an agent run at set times) holds back for up to 30 minutes so that people's messages go first, and then it starts. Should the schedule come due several times during that wait, it runs once. If busy servers delay runs often, add a server or raise `scheduler.max_concurrent_turns`.